Say your team repeats the same reporting guidance in every conversation and packages it as its own skill through the Skills API. Getting a Claude Managed Agents agent to use it requires two values in the agent's `skills` array, passed to the beta `agents.create()` call: the skill's ID from the Skills API, placed in `skill_id`, and the type that marks it as organization-made, `type: "custom"`.

```json
{ "type": "custom", "skill_id": "skill_abc123", "version": "latest" }
```